**Do and Don't: The Quality Standards for Zoom Plugin Skills Compared**

The contributing guide (`CONTRIBUTING.md`) of the partner-built Zoom plugin, a Claude plugin in the GitHub repository anthropics/knowledge-work-plugins, sets its quality standards as a "Do" list and a "Don't" list. Most of the items can be grouped by theme and read side by side.

| Theme | Do | Don't |
|---|---|---|
| Evidence | Verify all claims with official documentation, and link to official resources. | Include unverified information. |
| Limits of knowledge | Document known limitations prominently. | Speculate about undocumented behavior. |
| Code | Include working, tested code examples. | Copy proprietary code without permission. |
| Complexity | Keep examples simple and practical. | Over-engineer examples. |
| Currency | Remove outdated guidance that no longer matches the current plugin structure. | Include outdated or deprecated APIs without noting it. |

Two of the prohibitions carry conditions. The rule on proprietary code applies to copying done without permission, and the rule on outdated or deprecated APIs applies to including them without a note that says so.

One "Do" item has no counterpart in the other list. Contributors are asked to check that moved or renamed docs still have inbound links, meaning links from other files that point to them.

The same guide has a short code of conduct that covers behavior rather than content. Contributors are asked to be respectful and constructive, to focus on improving the documentation, to credit sources appropriately, and to follow Zoom's developer terms of service.